**Q: Oops, my script sent a Claude Enterprise invitation to a mistyped address. Can I take it back through the API?**

Yes, provided it has not been accepted yet. The Admin API has four invite endpoints:

```
POST   /v1/organizations/invites                invite a person
GET    /v1/organizations/invites                list invites
GET    /v1/organizations/invites/{invite_id}    read one invite
DELETE /v1/organizations/invites/{invite_id}    withdraw an invite
```

Use the two `GET` endpoints to find the invitation and check its status, then call `DELETE` with its `invite_id` to withdraw it. Send a new one to the right address with `POST`, which sends an invitation email.

For a Claude Enterprise (claude.ai) organization, the `GET` calls need an Enterprise Admin API key with `read:members`, and `POST` and `DELETE` need `write:members`.